A social media coordinator recognizes `_fbp` from her own campaigns and sees it listed for claude.ai as well. She wants to know which ad platforms are involved on Anthropic's sites.

Anthropic's Marketing cookies are all third-party cookies for targeted marketing, and they come from Google, Facebook, Reddit, TikTok, Twitter and Microsoft. On .anthropic.com and claude.ai they include:

- Facebook: `_fbc` (2 years) and `_fbp` (90 days)
- Reddit: `_rdt_uuid` and `_rdt_cid` (1 year each)
- TikTok: `_ttclid` (90 days)

Marketing cookies help Anthropic market its Services more effectively, but they are not necessary to deliver those Services. She can control how and when her personal data is shared or used by clicking "Terms and policies > Privacy choices" in the footer of anthropic.com or by enabling global privacy controls in her browser.